In a choir director's repertoire-planning tool, a helper function pulls the readable words out of each Claude reply and saves that string as the assistant turn. That habit loses something important once automatic summarizing is on.

Threshold compaction, the beta Messages API feature enabled with the `compact_20260112` edit and the `compact-2026-01-12` beta header, returns its summary as a `compaction` block in the response content. The API continues from the summary when a later request contains that block, dropping all content blocks before it. Saving only the text leaves the block out of the history.

The fix in the Python SDK is to append the entire content list after each request:

```python
messages.append({"role": "assistant", "content": response.content})
```

Any `compaction` block then travels with the conversation into the next call.